`/regulatory-legal:cold-start-interview` is the setup command for the `regulatory-legal` plugin in Anthropic's `claude-for-legal` repository. It learns three things: which regulators the user actually watches, what "material" means to that user, and where the user's policies live. The answers go into a plain-text file that the plugin reads from every time. None of them is permanent, since everything answered during setup can be changed later.

```
/regulatory-legal:cold-start-interview
```